**Q: Zoom Video SDK, Windows, C++. I have a user and a window. What call puts their video in it?**

`subscribeWithView`. The Canvas API lets the SDK render video directly to your window, and the video-rendering example in the Zoom plugin of anthropics/knowledge-work-plugins uses it in two steps. It first gets an `IZoomVideoSDKCanvas*` from `user->GetVideoCanvas()`. It then calls `subscribeWithView` on that canvas with the window handle, `ZoomVideoSDKVideoAspect_PanAndScan` for the aspect and `ZoomVideoSDKResolution_Auto` for the resolution. The return value is a `ZoomVideoSDKErrors`, which the example compares with `ZoomVideoSDKErrors_Success` to see whether the subscription worked.

```cpp
IZoomVideoSDKCanvas* canvas = user->GetVideoCanvas();
if (canvas) {
    ZoomVideoSDKErrors err = canvas->subscribeWithView(
        hwnd,
        ZoomVideoSDKVideoAspect_PanAndScan,
        ZoomVideoSDKResolution_Auto
    );

    if (err == ZoomVideoSDKErrors_Success) {
        m_userCanvases[user] = canvas;
    }
}
```